The Compliance API turns on and begins recording activity when an organization on Claude Platform on AWS accepts the terms for Enterprise Frontier Safeguards (EFS), which is in beta. The change reaches the accepting organization and every other eligible organization linked to the same Verification Portal profile at portal.anthropic.com. Timing does not provide an exemption: an organization linked to that profile after acceptance can also get the Compliance API.